One result out of four possible ones means that an Anthropic program is in effect for a platform's end customer on Claude Platform. After retrieving the customer's user profile, the platform may find `null` for the program, or an object whose status reads `pending`, `rejected` or `active`. The first three give no indication that the program applies. Only the last one does, so the check is that the program's key in `programs` holds an object and that its `status` equals `active`.